**Troubleshooting: users stare at an empty screen until Claude's whole answer appears**

*Symptom.* An application sends a request to the Messages API of the Claude API and shows nothing until the complete response is back. Users describe the product as slow.

*First check: is the response streamed?* Streaming lets the model begin sending its response before the full output is finished. The Messages API delivers a streamed response incrementally through server-sent events, so the interface can update while output arrives, or the application can do other work in parallel. The increments are called deltas, and they are not limited to prose: the stream includes deltas for text, for tool use and for extended thinking.

*Which number to watch.* Time to first token (TTFT) is the interval between sending the prompt and the model generating the first token of its response. It is particularly relevant with streaming, where the aim is a responsive experience. Streaming can significantly improve perceived responsiveness, since users see output in real time.

*If you cannot tell where the time goes.* Open Claude Code and run the command provided by the Claude API skill:

```
/claude-api latency-optimize
```

It measures the points at which your application is waiting on the Claude API, then tries out changes that reduce that wait while keeping output quality from dropping.

*Other levers.* Besides streaming, you can pick a faster model or trim tokens. Claude Haiku 5.5 offers the fastest response times for speed-critical applications, and fewer tokens in the prompt and output mean a faster response.